Fixing problems before they turn into tickets is one of the goals stated on a Claude Marketplace listing for IT and enterprise service teams. The method it describes has agents running in the background that spot issues in an organization's environment, follow them to their root causes, and write draft remediations. These are the background agents of Serval, the AI-native service management platform powered by Claude.